**Do I have to leave my computer on and babysit the desktop app while Claude Cowork works?**

Not for sessions in the cloud. Claude Cowork sessions that run in the cloud keep going in the background, and you can open the session from any surface to check its progress. For example, you could start a task in Claude Desktop and look in on it later from the web or Claude Mobile, where your plan includes them (on Enterprise, an owner has to enable Cowork on web and mobile).

The exception is a local session: on Pro, Max, and Ultra plans, a task started on your computer before October 6. Those need Claude Desktop open for the whole task and may end if the app closes or the computer sleeps.